**I want to build a 12-step wizard inside one tool call, asking one question, getting the answer, then asking the next. Will Claude chat handle that?**

Twelve steps is too many. With Model Context Protocol (MCP) elicitation on specification version 2026-07-28, each ask-and-answer cycle is a round: one `input_required` result from your remote server plus the call that answers it. In a Claude chat conversation, keep to nine rounds in a single tool call, because the call can fail beyond that. Twelve requests would also pass the separate limit of 10 requests per tool call.

Combining questions is the simpler design. A form in chat can hold up to 64 fields, so several wizard steps can share one request and one round.